An esports statistics bot installs a Python package successfully, yet its analysis code then reports that the package is missing. The bot has two ways to run things: a shell on the developer's server and a hosted sandbox.

With both the bash tool and the code execution tool in a Claude API request, Claude has access to two separate execution environments. The bash tool's commands run in the local bash session that the developer's application owns. The code execution tool runs in Anthropic's sandboxed container. State is not shared between them, so a package installed in the local session is absent from the container, and the reverse holds as well.

The developer should prompt Claude to distinguish the environments. For example: "The match data and installed packages are in the local bash session. The code execution container is separate and shares no state with it."